# Bash sandboxing in Claude Code: what it is and what it allows by default

When Claude Code installs a package or runs a test suite, Claude executes shell commands on your own computer. Out of the box, those commands carry your full reach: any file you can edit, they can change, and any website or server you can connect to, they can connect to as well.

Bash sandboxing narrows that reach. A *sandbox* is a set of limits that the operating system places on a program while it runs, and Bash sandboxing puts Claude's shell commands inside one. The feature is off until you turn it on, which you do by running `/sandbox` in Claude Code and choosing a sandbox mode.

## Default file access

The sandbox treats writing and reading very differently.

**Writing is restricted.** Sandboxed commands can write in two places by default: the folder you started Claude Code in, and a temporary folder that Claude Code creates. A write to any other location, such as a file placed directly in your home folder, can fail.

**Reading is mostly open.** Sandboxed commands can still read most of your files, and that includes many credentials. You can deny access to specific files that commands shouldn't read.

## Supported platforms

Bash sandboxing works on macOS, Linux, and WSL2. Windows users get it by running Claude Code inside WSL2. On Linux and WSL2, two packages must be installed before you turn the sandbox on. An organization can also require Bash sandboxing for a team.

The sandbox isn't a security boundary. Someone who can choose which commands Claude runs can get around it.